**Where a sandboxed Windows process can write under srt**

Three kinds of location accept writes from a sandboxed process on Windows: the roots that the current session lists in `filesystem.allowWrite`, the profile belonging to the sandbox account, and anything writable by `Everyone`. Reading is left untouched by this mechanism. The limit comes from a set of restricting security identifiers made up of `RESTRICTED`, `Everyone`, the sandbox account itself and a separate identifier per `allowWrite` root. Those identifiers are carried by the write-restricted token that Anthropic Sandbox Runtime (srt) uses in its Windows (alpha) implementation.